**Porting a Managed Agents project from the Claude API to Claude Platform on AWS. I expect fewer models with classifier refusals over there. True?**

No, the coverage is equal. On both platforms, classifier refusals (a safety classifier declining a request) are in beta for Managed Agents and are listed for the same nine models:

- Claude Fable 5.2, Claude Fable 5.1 and Claude Fable 5
- Claude Opus 5.6, Claude Opus 5.5 and Claude Opus 5
- Claude Sonnet 5.6 and Claude Sonnet 5.5
- Claude Haiku 5.5

Neither platform lists a Claude Mythos model for Managed Agents. That can surprise Claude API users, because the Messages API there does list Claude Mythos 5.2, 5.1 and 5. Classifier refusals are always on in Managed Agents.